A TypeScript developer wants to confine commands from inside her own Node program rather than from a terminal, and she needs to know what she can import and which types her editor will recognise.

Anthropic Sandbox Runtime (srt) works as a library through the `@anthropic-ai/sandbox-runtime` package. It exports `SandboxManager`, the main sandbox manager, and `SandboxViolationStore`, which handles violation tracking. It also exports eight TypeScript types:

```typescript
export { SandboxManager } from '@anthropic-ai/sandbox-runtime'

export { SandboxViolationStore } from '@anthropic-ai/sandbox-runtime'

export type {
  SandboxRuntimeConfig,
  NetworkConfig,
  FilesystemConfig,
  IgnoreViolationsConfig,
  SandboxAskCallback,
  FsReadRestrictionConfig,
  FsWriteRestrictionConfig,
  NetworkRestrictionConfig,
} from '@anthropic-ai/sandbox-runtime'
```

She can type her configuration object as `SandboxRuntimeConfig`, pass it to `SandboxManager.initialize`, and wrap each command with `SandboxManager.wrapWithSandbox`. The optional second argument to `initialize` is a `SandboxAskCallback`. The tool is a beta research preview, so its APIs and configuration formats may evolve.